A scientific computing lead set up an AI tool lab by lab during a trial. Now many more groups want it, and repeating custom installs for each one looks unmanageable.

The scale phase of Anthropic's Claude Science adoption roadmap covers this moment. Skills (such as saved lab pipelines) and specialists that worked during the pilot are rolled out to additional groups, and Research IT moves from per-lab installs to a managed deployment pattern with four parts:

- a standard daemon host per group, the machine that runs the local Claude Science daemon
- a vetted network allowlist
- a curated skill catalog seeded from the pilot
- a defined set of compute-dispatch targets, the places where compute jobs are sent

The roadmap also says that governance should be settled before scale, not after, and it lists onboarding the next wave of groups among this phase's actions.